# Worked example: finding a customer's question in a Managed Agents session stream

A developer building an order-support agent with Claude Managed Agents wants to display what the customer typed. The beta Stream Events endpoint, `GET /v1/sessions/{session_id}/events/stream`, supplies the session's events as server-sent events.

**Step 1: prepare the headers.** Following the example request, the developer sends `anthropic-beta: managed-agents-2026-04-01` for the beta and `anthropic-version: 2026-10-21` for the version. That pair is identical in the examples for the Claude API, Claude Platform on AWS and Google Cloud (Anthropic managed). This developer works on the Claude API, so the third header is `Authorization: Bearer $ANTHROPIC_API_KEY`, which presents the API key as a bearer token.

**Step 2: look at an event.** A 200 response can carry an event like this one:

```json
{
  "id": "sevt_011CZkZGPp1iBcp4kaQSihUm",
  "content": [
    {
      "text": "Where is my order #1234?",
      "type": "text"
    }
  ],
  "type": "user.message",
  "processed_at": "2026-03-15T10:00:00Z"
}
```

**Step 3: decide what kind of event it is.** The key `type` occurs at two levels. At the top level it reads `"user.message"`, so this is a user message event. Inside `content` it reads `"text"` and describes a single block.

**Step 4: extract the question.** Since `content` is an array and not a string, the developer reads the `text` of its first block and gets "Where is my order #1234?".

**Step 5: keep the remaining fields.** The event's `id` starts with `sevt_`, and its `processed_at` timestamp is `2026-03-15T10:00:00Z`. The developer stores both beside the question.